Incoming faxes at a chiropractic network are scanned, saved under names like `okafor_d_spine_xray.pdf`, and sent to the Claude API for sorting. The developer treats the document contents as sensitive but regards file names as harmless labels.

File names count too. Protected health information (PHI) includes any individually identifiable health information. In Claude API usage it typically appears in three places: message content (prompts and Claude's responses), attached files (images and PDFs), and file names or metadata associated with message content. A name that pairs a patient with an X-ray is PHI and should be handled like the scan.

Under Anthropic's Business Associate Agreement (BAA), some fields are not expected to contain PHI: workspace names, user information (name, email, phone number), billing data, and support tickets. That file name therefore shouldn't be pasted into a ticket to Anthropic support.